The Claude Cookbook recipe "Using Haiku as a sub-agent" shows a limit of its input files: the Apple PDFs it feeds to Claude Haiku 5.5 do not include Management's Discussion and Analysis (MD&A), segment commentary, or management's narrative about what moved net sales. In the sample output, the Haiku 5.5 sub-agent for Q4 FY23 said that finding the drivers for that quarter and for full fiscal year 2023 would require reviewing the MD&A section of the Form 10-K or the earnings press release.